By default, a read on the Plugins API for Claude Enterprise organizations returns data from the organization in which the key was created, with nothing extra on the request. Some keys have no organization of their own. For those, naming the target organization is always mandatory, and it is done with the `organization_id` query parameter on the `GET` request.